A developer at an accounting software company deployed a Claude Enterprise MCP tunnel without supplying any certificate, so setup generated the certificate authority (CA). With expiry approaching, she reruns setup hoping for a fresh CA and finds the same one still in place.

That is how the setup component works: on a later run it keeps a CA that is already stored. A replacement therefore removes the stored CA first. Working in the cluster or on the first host, she starts with these steps:

1. Print the CA fingerprint and record it.
2. Ask an Owner to create a setup token under **Setup tokens**.
3. Delete the stored CA.
4. Run setup.

Serving, checking and revoking steps follow. Before step 3, the tunnel must have room for a new CA under its limit of two. These steps apply only when no certificate was supplied.